**Troubleshooting: MCP servers and sandboxed network tools in Claude Code**

These entries cover changes from Claude Code 2.1.69 (March 5, 2026) and 2.1.70 (March 6, 2026). Run `claude --version` first to see which version is installed. MCP is the open standard that connects Claude Code to external tool servers.

*An MCP server's standard OAuth discovery fails.* Version 2.1.69 added the `oauth.authServerMetadataUrl` config option for MCP servers. Use it to specify a custom OAuth metadata discovery URL.

*A server needs reconnecting and you are working in VS Code.* Version 2.1.70 added a native MCP server management dialog. Type `/mcp` in the chat panel to enable or disable servers, reconnect, and manage OAuth authentication, all without switching to the terminal. That VS Code update also put a spark icon in the activity bar, listing all Claude Code sessions and opening them as full editors, and added a full markdown document view for plans where comments serve as feedback.

*A tool result fills the conversation with raw base64.* This was the behavior before 2.1.69. That release changed binary handling so that MCP tools returning PDFs, Office documents or audio save the decoded bytes to disk with the correct file extension. WebFetch also began saving binary responses alongside its summary.

*`gh`, `gcloud` or `terraform` cannot verify TLS certificates in the sandbox.* If you use a custom MITM (man-in-the-middle) proxy with `httpProxyPort`, look at `sandbox.enableWeakerNetworkIsolation`, added in 2.1.69. It allows Go programs like these three to verify TLS certificates in that setup. The setting is for macOS only.